**Decision guide: matching a Meeting SDK Electron symptom to its likely cause**

The Meeting SDK Electron 5-Minute Preflight Runbook is intended for the moment before deep debugging of a Zoom Meeting SDK integration in Electron. It is the file `skills/meeting-sdk/electron/RUNBOOK.md` in the partner-built Zoom plugin of Anthropic's knowledge-work-plugins GitHub repository. Using it is recommended practice and not a requirement of the skill, whose entrypoint is `SKILL.md`. Near its end is a fast decision tree with three branches, each of which starts from something the developer can observe.

**Is the app receiving 401 or signature errors?**
Three suspects are named for this branch. The claims in the signature that the backend generates may be at fault, there may be time skew, or the app credentials may be mismatched.

**Does the UI load while the join fails?**
Attention moves to what the app supplies for the join. The role may be wrong, the password field may be wrong, or the problem may lie in the ZAK, the credential associated with host start flows. Invalid meeting data is the other possibility.

**Do events behave randomly?**
The runbook points to the listeners. Either they were attached multiple times, or they were detached too early.

| Symptom | Where the runbook points |
|---|---|
| 401/signature errors | Backend signature claims, time skew, app credentials mismatch |
| UI loads but cannot join | Wrong role, ZAK or password field; invalid meeting data |
| Random event behavior | Listeners attached multiple times or detached too early |